Dependencies, prior fixes and dataflow traces are facts particular to one software project. In one code security product, they are referenced alongside the results of analyses that use no AI at all, and both sets of inputs feed the prompt chains and evaluation loops behind the AI features. Anthropic's customer case study describes this design at Semgrep, a cybersecurity company that uses Claude in Amazon Bedrock for many of those features.